**Onboarding memo: Console duties for our OAuth app**

To the new administrator: our product lets people log in by signing in with Claude (a Beta Service, so its behavior may change). Users who approve offline access get a sign-in connection, a lasting link between our app and their Claude account. This memo covers your part in the Claude Console.

*When a request is yours.* Connections come into play because we store refresh tokens. Expect three kinds of ticket: a user asks whether we are linked to their account, one user's access must end, or a refresh that used to work now returns an error. An organization that linked the app for billing is a different matter and is managed as a linked customer. A feature that needs user details only at the moment of sign-in uses the plain sign-in flow.

*Access.* You need the Admin role. Open the app from `https://platform.claude.com/customers/oauth-apps`; connections appear on two tabs.

*What each tab knows.* **Overview** has a **Linked customers** section with active connections of all types. Sign-in connections are typed `individual`, and their rows name no one. **User events** supplies the missing link: for each sign-in in the past 28 days it gives the **Connection ID** if there is one, and with the `openid` scope it shows the user's `sub` under **Identity**.

*Unlinking.* The Console works by connection ID, in this order:

1. Look up the `sub` on **User events** and copy the most recent **Connection ID**.
2. Switch to **Overview** and locate the row with that ID.
3. Pick **Unlink** in the row's menu, then confirm.

There is no undo. If no ID turns up, ask the user to unlink the app on claude.ai.